Decision machinery is the name for four rules that the model × effort cost walk requires. The walk is an eval-driven search for the cheapest Claude model tier and effort level (a cell) that still meets a quality floor. The rules are: pre-register the floor before round 1; require n >= 2 runs before promoting a cell that passes near the floor; re-test fails that land inside the noise bar, the run-to-run spread of baseline repeats; and treat pruning as calibrated deferral, not deletion.